`bot_installed` is a Zoom Team Chat webhook event, an HTTP POST that Zoom sends to a chatbot's Bot Endpoint URL. According to the Team Chat webhook guide in the partner-built Zoom plugin, found in Anthropic's knowledge-work-plugins repository, it fires when someone adds the bot to their account. The payload carries three fields:

```javascript
{
  "event": "bot_installed",
  "payload": {
    "accountId": "...",
    "userId": "...",
    "timestamp": 1234567890
  }
}
```

The guide gives its use case as initializing bot state or sending a welcome message. The handler finishes by returning status 200 with `{ success: true }`.